**Multi-agent session limits**

Multi-agent sessions in Claude Managed Agents, where a coordinator delegates to a roster of agents in separate threads, are limited to depth 1. The roster can contain at most 20 unique agents, and at most 25 threads can run concurrently. A coordinator may call multiple copies of the same agent. Consultation threads for the advisor, a model consulted for strategic guidance, don't count toward the thread cap. Archiving an idle thread frees a slot under the limit of 25.